The `page`/`next_page` scheme paginates remote (cloud) session transcripts in the Compliance API for Claude Enterprise, exactly as it does on the remote session list endpoint. `limit` defaults to 100 messages and accepts up to 1,000:

```bash
curl --fail-with-body -sS -G \
  "https://api.anthropic.com/v1/compliance/apps/sessions/remote/cse_01WpQrStUvXyZaBcDeFgHjK6/messages" \
  -H "x-api-key: $ANTHROPIC_COMPLIANCE_ACCESS_KEY" \
  -H "anthropic-version: 2026-10-21" \
  --data-urlencode "limit=1000"
```

A response that reaches its size limit ends the page early, with fewer messages than `limit`. Keep requesting pages until `next_page` is `null`.